A QA tester has been told that the Zoom sign-in on a staging build is finished. He wants a few fast checks that show whether the basics work before he writes detailed test cases.

The OAuth 5-Minute Preflight Runbook in the partner-built Zoom plugin for Claude lists three quick probes for Zoom OAuth. The token endpoint should return JSON with `access_token`. An API call to `/v2/users/me` should succeed with the bearer token. The redirect callback should receive a `code` and a valid `state`.

For the second probe, the runbook supplies a token health check that he can paste into a terminal once `ZOOM_ACCESS_TOKEN` holds the token:

```bash
curl -X GET "https://api.zoom.us/v2/users/me" \
  -H "Authorization: Bearer $ZOOM_ACCESS_TOKEN"
```

The runbook presents its validation commands as a way to verify OAuth plumbing in under a minute.